When Claude skips an API key that you saved for Claude Science, which is in beta, look first at where the chat lives. Open a fresh chat that avoids three conditions: being shared, being connected to your own compute (such as a server, lab machine, or cluster), and being in the new version of projects (beta). Next, check the site's entry under **Credentials** in **Settings > Capabilities**. The key has to be saved once more if that entry reads **Needs update**.